# Decision Guide: Where You Stood When Redesigned Claude Code Projects Entered Beta

This guide reflects what Anthropic announced on September 17, 2026, the day Claude Code's redesigned projects became available in beta. A redesigned project is one in which you describe the work and Claude manages it.

**You used Claude Code on a Pro or Max plan.** You were in the group eligible for the beta, though Anthropic opened it to select users first. If you did not have it on September 17, Anthropic said more Pro and Max Claude Code users would be joining over the following week.

**You already had projects on Pro or Max.** Those projects did not change at launch. Anthropic said they would stay as they were for now and be upgraded at a later point. A waitlist was available for earlier access.

**You worked in chat or Cowork.** The new version had not started there. Anthropic began the staged rollout with Claude Code and listed chat and Cowork among the places that would follow.

**You were on Team or Enterprise.** Both were also named as later stages, after Claude Code.

**You needed to leave your desk while work was underway.** A redesigned project accommodates this. Work in it continues after you step away, and you can steer it from your phone.